One-time sign-in codes stay off in a Claude Desktop organization with the Enterprise Admin Console until an administrator acts. The control is found at **Organization settings > Desktop 3P > Capabilities** and is labeled One-time sign-in codes. Release v20.24353.0 (2027-01-05) tied the managed configuration key `builtinBrowserSignInCodesEnabled` to this switch for such organizations, so the key took its state from the console.